Show notes for two hundred podcasts come out of one pipeline built on the Claude API, and its maintainer has been told to bring the cost down. Her first idea is to move everything to a cheaper model.

Cost optimization on the Claude API puts that move near the end. The levers come in two kinds and are worked in a fixed order. Free wins go first: prompt caching, input-token hygiene, loop hygiene, output-token hygiene and batch processing. They lower what she pays without lowering the quality of the notes. Tradeoffs go last: budgets, effort, model choice and multi-model architectures. Each of these exchanges accuracy for cost, and overshooting loses quality that the free wins never touch.

She therefore starts with prompt caching, works through the other free wins, and only then evaluates whether a model change is worth its quality cost.